Priya maintains a small web team's tooling. She has written a handful of one-job slash commands for Claude Code, and now she wants them to work together across a whole release instead of being typed one at a time with nothing remembered in between.

Guidance for this is in `advanced-workflows.md`, a reference file of the command-development skill. The skill belongs to the plugin-dev plugin in Anthropic's `claude-plugins-official` GitHub repository, and the file's path is `plugins/plugin-dev/skills/command-development/references/advanced-workflows.md`. It covers multi-step command sequences and composition patterns for complex workflows.

The file describes an advanced workflow as one that combines multiple commands, coordinates state across invocations, and creates sophisticated automation sequences. Its approach is to build complex functionality from simple command building blocks, so Priya's existing small commands are the raw material.